List projects is the Compliance API operation that covers every claude.ai project, including projects that nobody has used and classic projects that were deleted. Classic projects are the kind outside the new projects experience. Each project's ID is in the `id` field. Calling it takes two things: the Compliance API turned on, and the `read:compliance_user_data` scope. Since a key with that scope can read all chats, files, and projects in the organization, hold it on a key apart from the one used to set project tags (beta).